**Getting a resumed SSH conversation off a device**

An administrator who relies on automatic deletion may find that a session resumed from an SSH host on Amazon Bedrock, and its copy on the device, outlast the retention setting. `codeSessionRetentionDays` leaves both alone until `codeSessionRetentionIncludeSshAndWsl` is `true` as well. The manual route to end the copying is to have the user delete the session in Claude Desktop, which clears the device's copy while the host keeps its file with Claude Desktop's added turns. These sessions come from `/resume`, available in Claude Desktop 6.28899.6 or later for Linux or macOS hosts.